Claude Platform gives developers access to the Claude API for building AI-enabled products, services and agents. Anthropic describes it in three layers. Primitives are the building blocks for integrating Claude, including the Messages API and tools, with full control over every layer. Harnesses and infrastructure are what is needed to ship production-grade agents, including Claude Managed Agents. The operating system is the set of controls for deploying and managing agents across an organization, including authorization, governance and observability.